Claude Sonnet 5.5 accepts text and images as input and returns text. Its context window holds 1M tokens, and its maximum output on the synchronous Messages API is 128K tokens. The reliable knowledge cutoff, meaning the date through which the model's knowledge is most extensive and reliable, is June 2026. The training data cutoff for Claude Sonnet 5.5 falls in that same month.